**Q: I have the Code tab open in the Claude desktop app. How do I tell it which project on my laptop to work on?**

Use the row of controls under the prompt box. The first control is the environment selector, which sets where the Claude Code session runs. Click it and select the top entry in the **Local** group. Next, click the project folder control beside it, select **Open folder…**, and choose your project's directory.

Your screen may look different. If a new session shows the environment above the prompt box instead of under it, your app has the earlier layout, so check which layout you have before hunting for these controls. A small project you know well makes a good first folder.